A developer who wants structured training on using Claude through Google Cloud's Vertex AI can find it at academy.claude.com. One course there starts with accessing Claude with the API, then moves through prompt evaluation, prompt engineering techniques and tool use. Later sections take up Retrieval Augmented Generation, features of Claude, the Model Context Protocol, and agents and workflows, before a final assessment closes the sequence. Claude Academy lists this course under the title "Claude with Google Cloud's Vertex AI".